**Q: I'm new to this. Does every file I give Claude have to go through a tool result, even my own instruction file?**

No. The rule about sending text only in a `tool_result` block covers content your user wouldn't expect Claude to trust. Trusted files have other options on the Claude API.

If your user expects Claude to follow a file, its text can go in a user message. If it's an instruction file that only you, the operator, control, it can go in a `role: "system"` message on a model that accepts those. Load that file once. When it changes, append the updated version and leave the earlier one alone, since on models with preserved thinking, such as Claude Opus 5.6, rewording or deleting a system message invalidates the thinking after it.